# Who did what: AI and human roles in "How people check Claude's work"

Anthropic's Education Report "How people check Claude's work" (2026-09-10) examined how Claude Academy participants verify Claude's output. AI, rule-based processing and people each handled different stages of the study.

| Stage | Handled by | What happened |
|---|---|---|
| Interviewing | Anthropic Interviewer, a qualitative interviewer powered by Claude | Held the conversations under its standard consent flow |
| Thematic coding | An LLM | Coded the full corpus against the research questions; the exact list of transcripts behind each theme was kept for audit |
| Survey module | Deterministic (rule-based) processing | Parsed the structured answers |
| Quality review | A human evaluator | Reviewed at least 10% of every theme to find coding inconsistencies |
| Re-coding | Revised rubric | Every affected dimension was re-coded in full after the rubric was edited |
| Final analysis | A human | Reviewed and analyzed all newly coded data sets again |
| Writing | A human, with AI help in revision | The paper was fully written by a human |

Thematic coding means sorting interview content into recurring themes, and a rubric is the set of rules that guides the sorting. Because an LLM did the first pass, the report lists LLM-assisted coding among its limitations and names the audit lists, the rule-based cross-validation of the structured module, the human review and the full re-code as mitigations.

It would be inaccurate to call the report AI-written: AI conducted the interviews, produced the coding and helped with revision, while the text itself came from a human author.